The founder of a small scheduling startup has an AI helper working in her own company's Slack. Several customers now ask to install it in their workspaces, but her setup holds the posting credential for just one.

The Slack × Claude Managed Agents quickstart bridge (`anthropics/claude-quickstarts`) posts replies with `chat.postMessage`, using a static `SLACK_BOT_TOKEN`, the `xoxb-` Bot User OAuth Token. Its `skill.md` names two changes for a distributed (multi-workspace) Slack app. The first swaps the static token for a per-team store keyed on `metadata.slack_team`. The second adds the Slack OAuth flow.

The key is already on each session, because the bridge sets it at kickoff:

```
metadata: {slack_channel, slack_thread_ts, slack_team}
```

When Anthropic's idle webhook arrives with only a session ID, the bridge retrieves the session and reads its metadata back, so `slack_team` can select the token.